Beekeepers using a hive-journal app talk to the assistant in one long thread per season. Those threads began on Claude Opus 5.5, and the developer is about to write a script that closes them all so everyone restarts on the new model.

A forced restart isn't required. A conversation started on Claude Opus 5.5 or Claude Fable 5.1 can be continued on Claude Fable 5.2.

The exception concerns edited threads. Claude Fable 5.2 applies a prefix check to each request, which catches edits to earlier turns. If the app changed `system`, `tools`, or earlier messages in a thread, such as replacing the spring instructions with summer ones, continuing it on `claude-fable-5-2` can produce a 400 error saying that a `thinking` block "is bound to a different conversation." Sorting threads by whether they were edited shows which ones are at risk.